A release script for a law firm's contract-drafting plugin tries to switch members to the newest build and fix the description in the same request. It sends the word `latest` plus a description field, and gets `400`.

The Claude Enterprise Plugins API accepts exactly one field on a plugin update: `served_version_id`, which names the version members receive. That field is required. A `400` comes back if the body omits it, sets it to `null`, or includes any other field, and also if the value is `latest` or lacks the `pluginver_` prefix. The body should be exactly `{"served_version_id": "pluginver_..."}`. In the Python SDK, with a `write:plugins` key:

```python
client = anthropic.Anthropic()

plugin = client.organization.plugins.update(
    "plugin_01Hq3vX8kZcN2mB7pR4tY9wL",
    served_version_id="pluginver_01Jd5sK2nQ8wE4rT6yU1iO3p",
)

print(f"served_version_id: {plugin.served_version_id}")
```

The script has to supply a concrete version ID for the organization-owned plugin.